**Those next-prompt suggestions in Claude Code are generated locally and free, right?**

No. Each suggestion that appears after Claude responds comes from a short background request to the model your session is already using. That request counts toward your plan's usage limits, or toward your API costs.

Because the request reuses the conversation's prompt cache, it consists mostly of cache reads and a few output tokens. Claude Code also skips a suggestion when the prompt cache is cold, to avoid unnecessary cost. To stop these requests entirely, switch off **Prompt suggestions** in `/config` or set `promptSuggestionEnabled` to `false` in your settings file.